Lovable takes its name from a belief held by CEO Anton Osika: "Fundamentally, I think software should be about human emotions and the way to create products that really delight." In Anthropic's case study on the app-building startup, Osika also spoke about trust. He said that a trusted brand that people love and keep coming back to is "very, very rare in AI" and "not something that you magically achieve."